A father in Sierra Leone owns a basic smartphone but has no credit card or bank account, and he assumes a tutoring tool for his daughter would mean installing something he can't get. Rori, the Claude-based math tutor from Rising Academies, avoids that obstacle because it runs on WhatsApp, as does Tari, the organization's support tool for teachers. Neither requires a download or banking access. Owen Henkel, Product Manager at Rising Academies, gave two reasons for the choice. "WhatsApp is the main communication platform in Sub-Saharan Africa," he said, and "Many phone users can't access app stores without credit cards or formal banking."